**I keep a spreadsheet of our model dependencies. For Claude Opus 4.8, what goes under status, launch date and end of life?**

Under status, enter "Active (legacy)". Claude Opus 4.8 is still in service, but it is no longer the current Opus model; Claude Opus 5.6 is. The launch date is May 28, 2026, when Claude Opus 4.8 was released. For end of life, write "not sooner than May 28, 2027". That date, one year after release, is the earliest point at which retirement can happen, so don't record it as a scheduled shutdown day. The retirement of Claude Opus 4.8 could fall on that date or later, but it will not come before it.